**A minimal Agent SDK configuration: model plus system prompt**

An agent with no tool servers, no allowed tools, no sub-agents and no hooks is the baseline of Anthropic's agent-sdk-workshop guided demo. It names `claude-sonnet-4-6` as the model, supplies a base system prompt and sets the permission mode to `bypassPermissions`. In the Claude Agent SDK for Python it is written as:

```python
ClaudeAgentOptions(
    model="claude-sonnet-4-6",
    system_prompt=BASE_SYSTEM_PROMPT,
    mcp_servers={},         # empty
    allowed_tools=[],       # empty
    agents=None,            # none
    hooks=None,             # none
    permission_mode="bypassPermissions",
)
```

This object comes from `build_options()` in the demo's `agent.py` whenever every `config.py` switch is `False`.